Marisa runs a small pottery studio and mails a monthly update to past students about new classes and kiln dates. She already keeps her mailing list in tinysend and does much of her writing with Claude. She wants to know whether she can handle the newsletter from Claude as well.

The Claude marketplace lists a plugin for this, called Tinysend. Its description reads: "Write, send and follow your tinysend newsletters." Those three verbs match her monthly routine of drafting the update, mailing it and checking on it afterward. The listing names the maker as system operator.

To get it, Marisa opens the listing at claude.com/marketplace/plugins/tinysend and selects "Add to Claude", which opens in a new tab.